# How to set up the openshell-policy demo in claude-quickstarts

The `openshell-policy/` demo lives under `managed-agents/self-hosted-sandboxes/` in the anthropics/claude-quickstarts repository. It builds on `openshell/`, which runs each Managed Agents session in an NVIDIA OpenShell sandbox. Get `openshell/` working first, because its OpenShell, Docker and gateway checks all still apply. This demo's `start.sh` runs `openshell/on-work.sh` with `ON_WORK_HOOK=openshell-policy/dispatcher/hook.sh`, and that hook picks each session's policy.

Run these from `openshell-policy/`:

```
make dev && make test
make keys && make check
make apply ANT_FLAGS=--yes
make openshell-settings && make image
```

1. The first line builds a venv holding `agentpolicy` and the generated gRPC client, then runs the unit tests. They need neither API access nor OpenShell, since they run the real `../openshell/on-work.sh` against a stub `openshell`. With `openshell-prover` on PATH, `tests/test_real_prover.py` runs as well.
2. The second line signs the demo ceiling, the boundary that a profile must be proved inside, under `state/demo/` with a local key. It then proves the `hello` profile inside that ceiling. The check needs `openshell-prover`, which comes with OpenShell.
3. The third line names `agents` and `environments` and maps the worker environment to `hello`. Avoid a plain `ant apply .`, which would treat the skill files under `sandbox/` as skill resources. The user mints the environment key in the Console and stores it in `openshell-policy/.env`; the demos' CLAUDE.md tells Claude never to echo it.
4. The last line applies gateway settings (proposals on, auto-approval off), then builds the `openshell/` image and this demo's image on top of it.

Finally, open three long-running terminals for `make dispatcher`, `make reviewer` and `make audit`. A healthy dispatcher ends its output with `polling env=env_...`, while the reviewer and the audit collector each print one line and wait.